**Decision guide: which Claude project activity type answers your question?**

The activity feed of the Compliance API (`GET /v1/compliance/activities`) has separate types for project documents and project files. Documents are identified by `claude_project_document_id`, with tagged IDs such as "claude_proj_doc_01HX...", while files use `claude_file_id`, with IDs such as "claude_file_01HX...". Choose the type from the question you are asking.

**Was a document opened?** Filter on `claude_project_document_viewed`. Every such record has the document's ID and `claude_project_id`. A `filename` may accompany them, though it is optional and nullable.

**Did an attempt to reach a file fail?** Use `claude_project_file_access_failed` (object `ClaudeProjectFileAccessFailed`). Its required `claude_file_id` is the tagged ID of the file the request tried to access, and `claude_project_id` is required alongside it.

**Was a file removed from a project?** The type is `claude_project_file_deleted` (`ClaudeProjectFileDeleted`), which requires `claude_file_id` and `claude_project_id`.

**Did a file deletion request fail?** That outcome has its own type, `claude_project_file_deletion_failed` (`ClaudeProjectFileDeletionFailed`), so filtering on the successful type alone won't return it.

**Did a document deletion request fail?** Ask for `claude_project_document_deletion_failed` (`ClaudeProjectDocumentDeletionFailed`). Plan for thinner identification here, since `claude_project_id` is required but the document's ID is not. Both `claude_project_document_id` and `filename` are optional and can be null, and the name appears when it is known.

Several types can go into one request, because the `activity_types[]` query parameter takes an array of type strings.